Blank strings and empty objects near the top of a streamed block are placeholders in the Claude Messages API. A text block first appears as `{"type": "text", "text": ""}`, and a thinking block as `{"type": "thinking", "thinking": "", "signature": ""}`. A tool call is announced with a real `id` and `name` but with `"input": {}`. The content comes afterward through deltas that share the block's `index`. The event that delivers these initial shells, in its `content_block` field, is `content_block_start`.